A moving company estimates truck sizes from customers' typed item lists using the Claude API. The developer keeps a notes file of tuning attempts with one score per line, and cannot tell whether the prompt is getting better in general or only fitting the lists he has already examined.

The per-round table in a `/claude-api hillclimb` report answers this. Each round of the eval loop gets one row containing the round, a one-line description of the change, the train score (cases read while iterating), the test score (held-out cases), and the guardrail columns with their baseline ratios. Train and test sit side by side, so reading down the rows shows the generalization-gap trajectory. If train keeps rising while test stays flat or falls round over round, the report states that divergence explicitly instead of leaving the reader to notice it.